A Python helper defined as `chat(messages, system=None)`, written by a developer to wrap the Claude API's `client.messages.create`, can be called in two ways. Passing only `messages` sends the conversation without a system prompt. Adding `system=system` sends it with one, meaning a string that guides how Claude responds.

```python
# Without system prompt
answer = chat(messages)

# With system prompt
system = """
You are a patient math tutor.
Do not directly answer a student's questions.
Guide them to a solution step by step.
"""
answer = chat(messages, system=system)
```